With no changes to its settings, a Zoom meeting bot built from the Zoom plugin's Linux Meeting SDK bot guide tries to join up to 5 times, pausing 1 minute between tries. After a dropped connection it makes at most 3 reconnection attempts, starting from a 2-second delay. These defaults belong to `join_retry_attempts` (5), `join_retry_interval_ms` (60000), `reconnect_max_attempts` (3) and `reconnect_base_delay_ms` (2000). The guide is part of the partner-built zoom-plugin in the anthropics/knowledge-work-plugins repository.